"Will my allergen checker be overridden by the main agent's settings?" asks a developer at a meal-kit company. The checker is a separate agent with its own model, prompt and ingredient-lookup tools, and he wants it applied to 400 recipes in one batch.

In Claude Managed Agents (beta), he can turn on dynamic workflows for the main agent and list the checker in `workflows.predefined_agents`. A dynamic workflow is written by the session's agent, which runs it across many threads. A listed agent runs in the workflow run with its own configuration, just as a roster agent does when a coordinator delegates to it, so its model, system prompt, tools, MCP servers and skills come from its own config.

An agent that the workflow defines is different: it takes its prompt from the workflow and runs on the session agent's model. The checker can be listed only if it has no `multiagent` setting itself.